**Leaving room to think and act at high effort levels**

A Claude agent loop running with effort, the per-step reasoning depth setting, at `xhigh` or `max` needs space within every single request for both thinking and action. The guidance is 64k tokens or more per request. A generous whole-loop `task_budget` (beta on the Messages API for supported models, header `task-budgets-2026-03-13`) doesn't supply that space, because it is independent of the per-request limit. The parameter that should be at least 64k is `max_tokens`.